**Q: I've always used an empty commit or a rebase to kick off checks again. Doesn't every push trigger a fresh Claude review?**

Not necessarily. On github.com, Code Review (the managed service where Claude reviews pull requests) can keep an earlier review's result rather than start a new review when two conditions are both true:

1. The pull request still adds and removes the same lines, as it does after an empty commit, a clean merge of the base branch, or a clean rebase.
2. Nobody has resolved the thread of an Important finding, the severity for bugs to fix before merging, since that review.

An empty commit or clean rebase meets the first condition, so it may not get you a new review. Commenting `@claude review` will request one.